Go programs that leave the choice of Claude API credential to their environment see no reordering when they move from Anthropic Go SDK v1 to v2 and API version `2026-10-21`. A key in `ANTHROPIC_API_KEY` comes ahead of a token in `ANTHROPIC_AUTH_TOKEN`, with one logged warning if both exist. After them come `ANTHROPIC_PROFILE`, the workload identity federation variables and the active profile on disk. This lookup runs only when no credential option, such as `option.WithAPIKey` or `option.WithProfile`, is passed to `anthropic.NewClient`.